Joining a Zoom Video SDK session from a Windows app requires a session name, a user name and a JWT token. They go into the fields `sessionName`, `userName` and `token`, and the filled object is passed to `sdk->joinSession(context)`. In the Zoom plugin's "SDK Architecture Pattern" guide, audio is deferred: `context.audioOption.connect = false` is set before joining, and audio is connected afterwards in the delegate's `onSessionJoin` callback. The type of `context` is `ZoomVideoSDKSessionContext`.